**Q: We've had separate Chat and Chat + Claude Code seats on Claude Enterprise for a while, and I assumed we'd just renew the same mix. Is that right?**

For most organizations, no. When your next renewal comes and you sign a new contract, you move to the single Enterprise seat model. That one seat includes Claude Code, Cowork, Chat and more, so the split between chat-only members and members with Claude Code access goes away.

HIPAA-ready Enterprise organizations are the exception. They are provisioned with separate Chat and Chat + Claude Code seat types and aren't eligible for the unified seat. For questions about your upcoming renewal, ask your Anthropic Contact or Anthropic's Sales team.